**Q: After calling `client.interrupt()` on a `ClaudeSDKClient`, how can my code tell from the messages that the turn was interrupted? Python Agent SDK.**

Look at the `terminal_reason` attribute on the turn's `ResultMessage`. For a turn stopped with `ClaudeSDKClient.interrupt()`, its value is either `"aborted_streaming"` or `"aborted_tools"`, so check for both. That `ResultMessage` remains in the stream after the interrupt, and you reach it in the `receive_response()` loop that drains the interrupted task's messages. The drain is needed anyway before reading the response to a new query.

```python
from claude_agent_sdk import ResultMessage

# inside: async with ClaudeSDKClient() as client:
await client.interrupt()
async for message in client.receive_response():
    if isinstance(message, ResultMessage):
        if message.terminal_reason in ("aborted_streaming", "aborted_tools"):
            print(f"Interrupted task: terminal_reason={message.terminal_reason!r}")
```

`ResultMessage` is a dataclass, which is why attribute access such as `message.terminal_reason` works.